**Q: How does the Claude API tell me that a workspace has hit its cap on keys? I'd like my error handling to catch that case specifically.**

A: Look for HTTP status 400 with the error code `workspace_api_key_limit_exceeded`, which means the workspace has reached its limit of active API keys. Its `details` field is a `WorkspaceAPIKeyLimitExceededErrorDetails` object containing the same code:

```
error_code: "workspace_api_key_limit_exceeded"
details: WorkspaceAPIKeyLimitExceededErrorDetails
  error_code: "workspace_api_key_limit_exceeded"
```

Match on the code and not on the status alone. The organization-level error, `org_api_key_limit_exceeded`, also uses status 400 and means the organization has reached its own limit of active API keys.